august is a connector listed in the Claude plugin marketplace, where it carries the tagline "Understand your users with august Digital Twins". Its listing says that august builds digital twins of a company's users. These twins are trained on the company's own data so that, by august's description, each one thinks, decides and responds the way the real person it represents actually would.